`mode: enforce` is a setting in `.github/egress-firewall.yaml`, the network allow list of the anthropics/claude-agent-sdk-typescript repository.

```yaml
mode: enforce
```

The allow list names hosts that workflow jobs calling Claude may reach, besides any that GitHub's firewall allows by default. This setting is what makes the firewall block the rest, so the repository's CLAUDE.md tells coding agents to keep it.